**GitHub MCP server: over 100 tools**

The GitHub MCP server gives an agent more than 100 GitHub-specific tools over the Model Context Protocol (MCP), according to the Claude Cookbook's Observability Agent notebook (September 12, 2025). With them, an agent built on the Python `claude_agent_sdk` package can monitor workflows, analyze CI/CD failures and offer actionable insights for production systems. The notebook runs the server in Docker:

```python
github_mcp = {
    "github": {
        "command": "docker",
        "args": [
            "run", "-i", "--rm",
            "-e", "GITHUB_PERSONAL_ACCESS_TOKEN",
            "ghcr.io/github/github-mcp-server",
        ],
        "env": {"GITHUB_PERSONAL_ACCESS_TOKEN": os.environ.get("GITHUB_TOKEN")},
    }
}
```